**Code review: a named fallback list for `claude-opus-5-5` in Python**

The change under review adds server-side fallback, the beta Messages API feature that retries a refused request on another Claude model. The team has tested specific replacements, which is one of the situations the feature is meant for, along with wanting an answer from one request, not maintaining a model list, and calling over HTTP or without an SDK.

```python
response = client.messages.create(
    model="claude-opus-5-5",
    max_tokens=1024,
    fallbacks=[
        {"model": "claude-opus-5"},
        {"model": "claude-opus-4-8"},
    ],
    messages=messages,
)
```

**Blocking: the beta is missing.** Each request has to send `server-side-fallback-2026-07-01`. In the Python SDK, use the beta method with `betas`:

```python
response = client.beta.messages.create(
    model="claude-opus-5-5",
    max_tokens=1024,
    fallbacks=[
        {"model": "claude-opus-5"},
        {"model": "claude-opus-4-8"},
    ],
    messages=messages,
    betas=["server-side-fallback-2026-07-01"],
)
```

**Order and length.** Position in the list sets priority. The API tries `claude-opus-5` first and moves on to `claude-opus-4-8` only if no answer has come yet. Two entries are fine, and there is room for one more, since three models is the maximum.

**Future edits.** An arbitrary model ID won't do here. Every entry must be among the permitted fallback models of the requested model, so recheck the list whenever `model` changes.

**Optional.** An entry may also change settings for its own attempt, `max_tokens` being one, if a fallback model needs a different value from the 1024 on the request.

**Scope.** The pull request description says this protects against outages, and that claim should go. Fallback runs when a safety classifier declines the request and the category isn't excluded. Rate limits, overloads and server errors on `claude-opus-5-5` are returned as usual.